**Paying in time for more accurate Claude replies**

More accurate support replies can justify a longer wait for customers, provided a test demonstrates the gain in accuracy. The delay arises when one request to Claude depends on another: the reply step has to hold until the ticket-sorting step is complete, whereas a single Messages API request has no earlier step to wait on. This cost belongs to the two-step workflow, the Claude Platform build in which code sends the requests in sequence.